Sometimes a tool already holds the `id` of a Safety Case, such as `rvc_01Hq3Zt8KpWv5NcR2yLbXs7D`, and wants only that record instead of a list. The beta Safety Cases API, through which an organization reads and answers the cases Anthropic sends it, supports this single read: append the ID to the cases path and send a GET request. Within the Compliance API, the route is:

```http
GET /v1/compliance/review/cases/{case_id}
```